Shading simulations in a solar-installer design assistant take about six minutes. The developer planned a second tool, `fetch_simulation`, only so that Claude could collect the numbers afterward.

Async tools on the Messages API make that extra tool unnecessary. The application answers the slow call at once with a `tool_result` whose `status` is `"running"`. When the work ends, it sends a late result: a new `tool_result` block, in the next `user` message, that reuses the original call's `tool_use_id`. A final late result needs no `status` field. If Claude called the wait tool, which must be declared in `tools`, the same message answers that call too:

```json
{
  "role": "user",
  "content": [
    { "type": "tool_result", "tool_use_id": "toolu_02", "content": "A result arrived." },
    { "type": "tool_result", "tool_use_id": "toolu_01", "content": "Job 31: south roof shaded 8% of the year." }
  ]
}
```

Here `toolu_02` is the wait call and `toolu_01` is the simulation.